**The `/design` command in Claude Code**

`/design` takes a brief that names what you want drawn. Claude drafts the design as artboards on a single canvas, then publishes that canvas as a Claude Design artifact on claude.ai. The command requires Claude Code v2.1.265 or later and a session where artifacts are available. On Team and Enterprise plans, the Claude Design template must be turned on for the organization.

```text
/design a settings screen for a mobile banking app
```